`ant messages create` is the CLI command for sending a Messages API request to Claude, and it accepts the request body as YAML in a heredoc. For structured outputs, which make Claude's response follow a JSON schema, the YAML includes `output_config.format` with `type: json_schema` and a `schema:` block, alongside `model`, `max_tokens` and `messages`.

```bash
ant messages create <<'YAML'
model: claude-opus-5-6
max_tokens: 1024
messages:
  - role: user
    content: "Extract the name: John Smith wants a demo."
output_config:
  format:
    type: json_schema
    schema:
      type: object
      properties:
        name: {type: string}
      required: [name]
      additionalProperties: false
YAML
```